Appearing in the official brand guide is not enough on its own for a brand's voice traits to get a High confidence rating; templates or calls must demonstrate them as well. Traits found in just one document type, or inferred from several conversations, score Medium, while those inferred from indirect evidence or from one source score Low. These rules govern the Voice Attributes section in the confidence scoring guide of Brand Voice, Tribe AI's brand guideline plugin for Claude Cowork.